Two students on the Free plan try the same claude.ai connector to process survey data. For one, the long job starts in a new chat. For the other, Omar, the tool fails, and he searches his settings for a switch.

The tool works only as an MCP task, a job that a Model Context Protocol (MCP) server runs itself. Only some accounts get MCP tasks in new chats in the unified Claude experience on the Free plan. The same limited availability applies to recurring work scheduled from a chat or from Cowork.

Omar won't find a switch, because no setting turns MCP tasks on for an account. When a task-only tool fails in one of those two places, the way forward is to run it from a Claude Code terminal session on a paid plan.